The Claude apps gateway's protocol was part of Anthropic's June 29, 2026 announcement. Anthropic wrote, "We're also publishing the protocol the gateway uses, so other gateway developers can implement the same features." The gateway itself is a self-hosted control plane for Claude Code whose features cover identity, policy, telemetry, routing and spend caps.